**Which Claude API has the thing where tool calls can be held for my sign-off? And must I opt in somewhere?**

You're describing permission policies, and the API that supports them is the Managed Agents API. No activation step exists for the feature itself, because permission policies are always on in Claude Managed Agents. What you choose is the policy for your tools: `auto` lets the server allow, deny or ask, `always_ask` makes each call wait for your approval, and `always_allow` runs calls without a check. You set these in the agent's `tools` configuration.

Always on doesn't mean generally available. The feature is in beta on every model, and requests need the beta header `managed-agents-2026-04-01`.